Wine preferences that a restaurant's pairing agent learns are supposed to be saved by a helper script. In staging and in production the script fails with 403, but with different text. Both run in `limited` cloud sandboxes on Claude Managed Agents (beta) and call the Claude API's memory endpoints.

Memory store, memory and memory version requests fail from these sandboxes in two ways. Staging shows a message starting with `This credential's organization is not allowed from this sandbox or network.`, which means another organization owns the API key. Production shows one starting with `Requests sent from a sandbox with restricted network access are not allowed to create, change or delete memory stores or memories.`, returned for other memory requests that make a change.

In both cases the developer moves the helper's calls out of the sandbox. Editing `allowed_hosts` fixes neither message.